**Avoiding a flood of false re-reviews**

A security job for Claude Enterprise plugins re-downloads a version whenever its scan result changes, so a night when results might be unavailable for all scanned plugins in a Plugins API response could trigger needless downloads. The job should leave out the `content_scan` tests for those plugins that night and record no change. Suspicion is warranted when the condition singles out a plugin among others with normal results, or persists over consecutive runs; those plugins get flagged. The reading that marks this condition is `scan_unavailable`.